**Design note: features beyond the core MCP server capabilities**

A Model Context Protocol (MCP) server on version 2026-07-28 sometimes supports something that the everyday fields of `ServerCapabilities` do not describe. That type, defined under `server/discover`, names `logging` (deprecated as of 2026-07-28), `completions`, `prompts`, `resources` and `tools`, plus the two map-shaped fields `experimental` and `extensions`. All seven are optional. Three routes exist for anything outside the first five.

*Extensions.* An optional MCP extension that the server supports goes in `extensions`. Each key is an extension identifier, and each value is a settings object for that extension. When there is nothing to configure, an empty object still indicates support. Naming is constrained: keys MUST obey the `_meta` key naming rules, and the prefix cannot be dropped. The Tasks extension shows the pattern:

```json
{
  "extensions": {
    "io.modelcontextprotocol/tasks": {}
  }
}
```

*Experimental features.* A non-standard, experimental capability belongs in `experimental`. Its type is `{ [key: string]: JSONObject }`, a map from strings to JSON objects.

*Additional capabilities.* The schema defines the known capabilities but leaves the set open, so any server can define additional ones.

The `extensions` and `experimental` fields share the same type, so shape alone does not tell a server author which to use. Purpose does. Support for an MCP extension such as Tasks is declared under `extensions` with its prefixed identifier, and a non-standard feature still being tried out is declared under `experimental`.